`cwd` is a string field in a `.claude/launch.json` configuration entry that sets the working directory of a preview server in the Claude Desktop Code tab. The value is relative to your project root, and when the field is omitted the project root is used. To reference the project root explicitly, write `${workspaceFolder}`.

```json
{ "name": "my-app", "runtimeExecutable": "npm", "runtimeArgs": ["run", "dev"], "cwd": "${workspaceFolder}" }
```